OAuth and identity questions, and Contact Center apps that run in the Zoom client, are two topics that the Zoom plugin's iOS Contact Center guidance hands off to other skills in the plugin. Identity and OAuth work chains to the `oauth` skill, while apps inside the Zoom client chain to the `zoom-apps-sdk` skill. Both routes are listed as common chains in `contact-center/ios`, a skill in the `anthropics/knowledge-work-plugins` repository.